An upstream with a `groups` list changes what a Claude apps gateway (Claude Code v2.1.268 or later) writes into `modelPricing`, the managed setting that sends `pricing` rates to clients. When such an upstream is the first one that serves a model ID, the gateway adds no override row for that ID. Developers then see Claude Code's own rate for the ID times the `multiplier`. That rate is the model's standard rate when Claude Code recognizes the ID.